**Does Anthropic's Privacy Policy cover Claude for Work or not? I've heard both answers from people who sounded sure.**

It depends on the role Anthropic is playing. When Anthropic acts as a data controller in providing Claude services to your organization, the Privacy Policy describes how it collects, uses and shares personal information. Where Anthropic acts as the data processor for use of the Claude for Work plan (Team or Enterprise), the Privacy Policy does not apply, and neither do the Consumer Terms of Service.

The policy is published at https://www.anthropic.com/legal/privacy. Use of your Work account itself is governed by the agreement between Anthropic and your organization, and your organization's Primary Owner is the person to contact for details of that agreement.